**We have our own postmortem sections and our own severity scale. How do I get Claude Cowork to use ours without re-supplying everything for each incident?**

Two steps cover this. First, provide your postmortem template as context. When Claude has the template, the output drops straight into your sections, your severity scale, and your action-item format.

Second, create a project from your incidents folder. Doing so keeps three reference documents attached: the template, your severity definitions, and your blameless-language guide, which steers wording toward system behavior and away from individual fault. In your prompt, refer to the template directly, for example by asking Claude to "draft the postmortem in our template with owners on every action item."